Picture a task in which Claude looks up a library's release page, edits a configuration file, runs the test suite and then calls a tool that a third party hosts. Each step matches one kind of built-in tool: the lookup uses web search and fetch, the edit uses file operations, the test run uses Bash, and the third-party call goes through an MCP server, which connects to external tool providers. Those four groups make up the built-in tools that Claude Managed Agents, currently in beta, gives to Claude.